`SSL certificate verification failed (UNABLE_TO_VERIFY_LEAF_SIGNATURE)` makes sessions fail in the Claude tab of Claude Desktop on third-party (3P) with an LLM gateway. It means that Claude Code couldn't find the certificate authority (CA) that issued the gateway's certificate. Two situations can produce it: the gateway doesn't send its intermediate certificate, or the certificate comes from a private CA that the device doesn't trust.